Virtual Background files in the Zoom Users API are managed at two levels, for a user and for a group. At either level POST uploads files and DELETE deletes them. The partner-built Zoom plugin in Anthropic's knowledge-work-plugins repository gives the four operations with these IDs; `uploadVBuser` orders its words differently from the other three.

```
POST   /users/{userId}/settings/virtual_backgrounds    uploadVBuser
DELETE /users/{userId}/settings/virtual_backgrounds    delUserVB
POST   /groups/{groupId}/settings/virtual_backgrounds  uploadGroupVB
DELETE /groups/{groupId}/settings/virtual_backgrounds  delGroupVB
```